**Q: I run our LLM gateway. `GET /v1/models` clearly returns Claude models, yet users of the Claude add-in for Word still hit "Enter model name". I figured they could type an ID and move on. Can't they?**

Usually not. On a gateway with `gateway_api_format: anthropic` whose list contains Claude models, the Claude for M365 add-in replaces an entered ID that isn't on the list, so manual entry usually doesn't help.

Seeing that screen despite a populated list means the add-in's test requests to the listed models failed. The fix is on the gateway side: correct the list that `GET /v1/models` returns, or allow the user's token to call those models. Giving users an ID to enter is an option for the other case, where the list contains no Claude models at all.